A backend developer has opened a large pull request (PR) and knows his reviewers will struggle to see how the services call each other from the code alone. The Miro connector lets Claude turn a prompt, a PR or a spec into a diagram directly on the Miro canvas. Its listing names four kinds: architecture, sequence-flow, ERD (entity-relationship diagram) and user-journey diagrams. He gives Claude the PR and asks for a sequence-flow diagram on the team's Miro board, so the reviewers can follow the order of calls. When a colleague on the data side has only a written spec for new tables, she can ask for an ERD the same way, and a designer can start a user-journey diagram from a plain prompt.